**Getting a bot token for Claude Code's Telegram plugin**

The first setup step of the Claude Code Telegram plugin produces a bot token that looks like `123456789:AAHfiqksKZ8...`. The digits and the colon at the front belong to the token, so the user copies all of it. Getting one requires two choices: a display name for chat headers (free text, spaces allowed) and a unique username that ends in `bot` and becomes the bot's `t.me/` link. Both are supplied in a Telegram chat with @BotFather after sending it the `/newbot` command.